`example_policy` is a sample host-allowlist `url_policy` for the browser toolset (`browser_toolset_20260801`) in the Anthropic Python SDK, and it falls short of production needs. A production policy must parse each address the way a browser reads it and account for the many spellings of a single host or IP address. One visible limit of the sample is that its scheme test, shown below, matches the `localhost:` in a bare `localhost:3000`, so it takes that for a scheme and refuses the address.

```py
with_scheme = url if re.match(r"[a-z][a-z0-9+.-]*:", url, re.I) else f"https://{url}"
```